**Inventory-planner skill: stock already on order**

The inventory-planner skill in Anthropic's small-business plugin lists forgetting what is already on order among its gotchas. It calls the result the classic double-buy: two orders for the same item three weeks apart, usually placed right after a stockout scare. The skill's good example takes both on-hand units and inbound units off the target quantity, rounds what remains up to full cases, and asks the owner to speak up if the inbound number is wrong, because that changes the order.